While moving a food bank's volunteer-shift assistant off its hand-written loop, a developer pauses over the `try`/`except` block that caught failures and built results flagged `is_error`. Does each function now need its own version of that code?

With the SDK tool runner, the beta abstraction that runs Claude's tool loop, it does not. A tool function can simply raise an exception, because error wrapping is handled internally along with result formatting and conversation management. Anthropic's "Build a tool-using agent" tutorial does this with `ValueError("Too many attendees (max 10)")`. The food bank's Python equivalent:

```python
import json
from anthropic import beta_tool

@beta_tool
def book_shift(date: str, volunteers: list[str]) -> str:
    """Book volunteers onto a shift.

    Args:
        date: Date in YYYY-MM-DD format.
        volunteers: Volunteer names.
    """
    if len(volunteers) > 6:
        raise ValueError("Too many volunteers (max 6)")
    return json.dumps({"status": "booked"})
```

The developer passes `tools=[book_shift]` to `client.beta.messages.tool_runner()` and calls `.until_done()` to get the final message.